**One set of keys for every new artifact**

An IT trainer is writing a keyboard cheat sheet for colleagues who use Claude. She has started separate columns for decks, documents, and things Claude builds from scratch, assuming each one is entered and exited differently.

She can merge the columns. Artifacts opened from a Claude conversation appear in the artifact panel beside the chat, and moving in and out of that panel works the same for every new artifact, whether or not it was made from a template. Tab reaches the artifact, Return (Enter on Windows) opens it, Tab moves through the header and into the content, and Escape steps back out.

Her sheet needs two footnotes. Legacy artifacts lack the Escape route out of their content, and an artifact opened on its own page from the Artifacts tab has no panel to close.